A newly hired advisor asks for a review briefing and fears she'll be left staring at a blank screen, unsure whether anything is happening or what might be missing. The `/pre-meeting` skill in Anthropic's Claude for Financial Advisors plugin has Claude say, before its multi-system pull, what it will gather and why, so the wait doesn't look like a silent hang. In the same breath Claude names each system whose tools it looked for and didn't find, offering to connect it, since advisors don't notice a gap on their own. The offer never blocks the work.

An unconnected custodian (source 3) and the research platform go unnamed in that line. A provider the advisor already said they lack isn't raised again anywhere, and no "connect this" language is left in the document.